The Community Impact Guidelines are the part of the Code of Conduct in Anthropic's anthropics/claude-code-action repository that community leaders follow when determining the consequences for an action they deem a violation. The guidelines have four numbered levels: 1. Correction, 2. Warning, 3. Temporary Ban and 4. Permanent Ban. Each level describes a community impact and the consequence that goes with it.